Choosing between the Anthropic managed and Google managed versions of Claude Models on Google Cloud doesn't change the status of schema-constrained output, which is stable on both. The status is also stable on Amazon Bedrock, Amazon Bedrock (bedrock-runtime), Claude Platform on AWS, Microsoft Foundry and the Claude API itself. Those seven are the listed platforms for the feature called structured outputs.